Tidying an old system message that defined a tool, whether by changing its wording or dropping it from the history, alters what was already sent to the Claude API. Messages that define tools by value under the `inline-tools-2026-09-15` beta get no exemption here: only appending a new one leaves the earlier history intact. The mechanism that treats the change as an ordinary edit is the prefix check for preserved thinking, which asks whether the conversation ahead of each replayed `thinking` block is still the same.